`hostContext.safeAreaInsets.{top, right, bottom, left}` gives an MCP App (an interactive interface inside a Claude conversation) four pixel values describing the safe area, the region that Claude's navigation bar and chat input don't obscure. The app reads them and applies them as padding on its root container. For scroll-snap containers, it can apply them as `scroll-padding`, so that items come to rest within the visible region.